**Briefing: Results Reported in Anthropic's Attention Case Study**

**Subject.** Attention runs a platform of AI agents, with Claude as the reasoning engine, that handles administrative work for sales teams. The figures below come from Anthropic's customer case study, which lists Attention's models as Claude Haiku, Sonnet and Opus and gives no versions.

| Measure | Figure | Whose claim |
|---|---|---|
| Total admin work automated | More than 1.6 million hours | Attention's estimate |
| Admin per client interaction | About 20 minutes | Attention's estimate |
| Time saved per rep on manual tasks | 10+ hours per week | Case study |
| Post-call administrative work automated | 90% | Case study; customers described the accuracy as near-human |
| Improvement in win rates | Up to 40% | Reported by Attention customers |
| Coaching efficiency at Abridge, an AI healthcare company | 5x improvement | Case study |
| Time saved by Engine's go-to-market team | Over 250 hours per week, collectively | Case study |

**Reading the figures.** The 40% number is an upper bound ("up to"), and it comes from Attention's customers. Engine's 250 hours is a team total, whereas the 10+ hours figure is counted per rep.

**How the case study explains the win rates.** It attributes them to trust in three kinds of Claude-generated output: coaching scores, CRM data and follow-up emails. When a coaching score is reliable, managers use it, reps improve and win rates rise. A well-calibrated follow-up email gets sent by the rep, and the deal progresses. On this account, the results depend on outputs being good enough that sales teams act on them in live deals.